`install/ant.sh`, a script hosted on platform.claude.com, installs the `ant` CLI for the Claude API on macOS, Linux and WSL (Windows Subsystem for Linux). It is fetched with curl and piped to `sh`:

```bash
curl -fsSL https://platform.claude.com/install/ant.sh | sh
```

macOS has a second route, which goes through Homebrew and uses the name `anthropics/tap/ant`:

```bash
brew install anthropics/tap/ant
```